**Securities reports, analyst reports and financials through one connector**

Primary disclosures such as securities reports and timely disclosures can be reached from AI apps and tools alongside analyst-written industry and trend reports, expert insights and standardized company financials. All of this content is described on the Claude marketplace page for the Speeda connector. That page presents the coverage as growing, in its words "with new data and features added continuously."